**Is a reranker mandatory for the fraud-review cookbook's precedent search?**

*I thought hybrid search in the MongoDB Atlas example for Claude Managed Agents always ran a reranking pass, and I haven't set one up.*

Reranking, a second pass that rescores and reorders the retrieved precedents, is optional. The host-side Python code builds the reranker function only when two conditions hold: `ENABLE_RERANK` is set and an `ai_client` exists. In every other case the value is `None`:

```python
reranker = (
    (lambda q, ds, top_k: rerank(q, ds, client=ai_client, top_k=top_k))
    if (ENABLE_RERANK and ai_client)
    else None
)
```

Setting the flag without a client is therefore not enough. When there is no reranker, the `hybrid_search_similar_frauds` tool still runs its combined vector and full-text search, and it returns the first `k` candidates in their existing order.